A developer running a Go service that tags news articles studies her logs. One Claude API call ended in a 5xx server error, yet the client made a single attempt. She expected automatic resends and suspects a bug.

A response header can explain it. For most methods in the Anthropic Go SDK, such as `client.Messages.New()`, a response may include `x-should-retry` with the value `true` or `false`. When that header is present, the SDK follows it instead of the status code. A `false` stops a retry that the status would normally trigger, and a `true` asks for one.

To check, she extracts the `*anthropic.Error` with `errors.As` and prints `apierr.DumpResponse(true)`, the serialized HTTP response.

Some create methods, such as `client.Beta.Agents.New()`, are stricter. They retry only on 429 or a failed connection, and return other errors even with `x-should-retry: true`.